**Handover memo: from EFS setup admin to onboarding engineer**

Our Google Cloud project is now enrolled in Enterprise Frontier Safeguards (EFS) for Claude Models on Google Cloud (Google managed). EFS is a beta (Google Cloud says Preview) that stores retained prompts and responses in our own bucket. We're the platform, and the companies we serve Claude to are end customers.

**What I finished.** Enrollment has a fixed order, Anthropic and then Google. I turned on the project that calls Claude in the Verification Portal, under **Programs**, **Enterprise Frontier Safeguards**, **Google Cloud projects**. Had it been absent from that list, I would have asked our account team. Next I asked our Anthropic account team to get Google to enroll the project. When they confirmed, I turned on the `aiplatform.googleapis.com` service and enabled our models in Model Garden. The 15-minute wait required before sending requests is over.

**What to change before the first end customer.** Saving the bucket needed admin access, so this shell still has an admin token. Clear it:

```bash
unset ANTHROPIC_AUTH_TOKEN
```

Then leave the `ant` CLI's admin profile. For onboarding calls, sign in with the CLI to our default workspace, or use another credential meant for onboarding calls.

**Where to start.** Download Anthropic's eligibility list and match the end customer against it. Record the list's ID, which begins with `elst_`, because creating the end customer's user profile requires it. If the company isn't on the list, ask our account team. The standard onboarding steps cover a new end customer who uses our product and our bucket, and other arrangements follow special-case rules.